Deciding which breaks matter is kept for people, even though the investigation of those breaks is given to Claude in the operating model that Anthropic describes for investment firms. Claude also takes on statement checks and inboxes in the same function. This division belongs to the middle-office operations seat in Anthropic's guide "The AI investment firm".